**Finding out what an MCP server supports**

A client of a Model Context Protocol (MCP) server may want to know which protocol versions that server speaks, which capabilities it offers, and what other metadata it publishes. Under MCP specification version 2026-07-28, one request covers all of these questions. It travels from client to server and asks the server to advertise this information. Its method name is `server/discover`.